**A "Chat paused" card appeared in the Claude Science desktop app. Does that automatically send safety feedback, and what's in it?**

No, safety feedback is sent only when a member submits it from the **Chat paused** card, which appears when Claude's safeguards pause a chat. The submission consists of your optional comment and a copy of that conversation, and members are reminded of this before submitting. Known credential formats and email addresses are redacted. Anthropic uses the feedback for future improvements to its safety systems. It isn't accepted from organizations with HIPAA compliance or customer-managed encryption keys. The standalone app has closed, and Claude Science is now in Claude.